HIPAA readiness covers eligible features of the Claude API for processing protected health information (PHI), and it leaves out several of Anthropic's own products. Claude Code is not covered. Neither are the consumer plans: Claude Free, Pro, Max, and Ultra. Usage through the Claude Console interface is also excluded, with one distinction: enabling HIPAA readiness from Console settings is supported, while processing PHI through the Console is not covered.